History shortening for the Claude API computer use tool has two recommended methods, and the model determines which applies. On-demand compaction, which is in beta, is the method for models with preserved thinking. Pruning, meaning the removal of older screenshots, is the method for all other models. Pruning is discouraged on the first group because taking a screenshot out of the history invalidates the thinking that came after it.